**`classification_report` and `confusion_matrix` inside `evaluate`**

`classification_report` and `confusion_matrix` are the two scikit-learn functions that produce the scores in `evaluate`, the Python scoring function of the Claude Cookbook guide "Classification with Claude" (May 19, 2024). Before either one is called, the true labels `y_true` and the predicted labels `y_pred` are both normalized with `.strip()`. Each function receives `labels`, the list of ticket category names, and `classification_report` also receives `zero_division=1`.

```python
from sklearn.metrics import classification_report, confusion_matrix

y_true = [label.strip() for label in y_true]
y_pred = [label.strip() for label in y_pred]
report = classification_report(y_true, y_pred, labels=labels, zero_division=1)
cm = confusion_matrix(y_true, y_pred, labels=labels)
```